# How to set up a writer agent and session for Outcomes (Claude Managed Agents, Python SDK)

Outcomes pairs a writer agent with a grader agent that checks its work against a rubric. The `user.define_outcome` event and the `span.outcome_evaluation_*` events belong to the Managed Agents beta. The code below follows the Claude Cookbook Outcomes guide of May 3, 2026, which needs three calls: one each for an environment, an agent and a session.

```python
import os
import anthropic

BETAS = ["managed-agents-2026-04-01"]
MODEL = os.environ.get("COOKBOOK_MODEL", "claude-sonnet-5-5")
client = anthropic.Anthropic()

env = client.beta.environments.create(
    name="research-brief",
    config={"type": "anthropic_cloud", "networking": {"type": "unrestricted"}},
)

writer = client.beta.agents.create(
    name="Research Analyst",
    model=MODEL,
    system="""You are a research analyst. You write one-page business briefs.
Cite every factual claim with an inline footnote [n]. End the brief with a Sources section in this exact format, one entry per line:
[n] "verbatim quote from the page, 25 words or fewer" - Title - URL
Only cite pages you actually fetched and read. The quote must be copied character-for-character from the page. Cite no more than 6 sources total. Pick the strongest; do not pad. Save the brief to /mnt/session/outputs/brief.md.""",
    tools=[
        {
            "type": "agent_toolset_20260401",
            "configs": [
                {"name": "web_search"},
                {"name": "web_fetch"},
                {"name": "read"},
                {"name": "write"},
            ],
        }
    ],
    betas=BETAS,
)

session = client.beta.sessions.create(
    agent={"type": "agent", "id": writer.id, "version": writer.version},
    environment_id=env.id,
    title="Brief: EV fast-charging unit economics",
    betas=BETAS,
)
```

**Step 1, the environment.** It is an `anthropic_cloud` environment with `unrestricted` networking.

**Step 2, the writer.** Four tools come from `agent_toolset_20260401`: `web_search`, `web_fetch`, `read` and `write`. The system prompt fixes where the deliverable goes, `/mnt/session/outputs/brief.md`, and caps the brief at six sources, each carrying a short word-for-word quote. That format gives the grader concrete work: it can fetch each cited URL, look for the quoted string on the page, and judge whether the quote backs the claim.

**Step 3, the session.** It refers to the writer by `id` and `version` and to the environment by `environment_id`. Both the agent call and the session call receive `betas=BETAS`.